**Q: I assumed every organization in Claude for government has to get its seats out of a billing account's pool. Is that always true?**

There is an exception. An organization that creates its own seat tiers has no need for a seat pool. The pool model applies when a billing account has a pool of seats: a tenant administrator then divides it among the funded organizations on the **Seats** page of the tenant admin portal. Keep the pool separate from the billing link in your mind, though. Every organization in Claude for government still has to be linked to exactly one billing account, including one that defines its own tiers.